**`tasks/get` in MCP SEP-1686**

`tasks/get` retrieves the current state of a task, taking a `taskId` string. SEP-1686 (Tasks), a Model Context Protocol proposal created 2025-10-20, describes the response in TypeScript notation:

```typescript
{
  taskId: string; // The task identifier
  status: TaskStatus; // Current task state
  keepAlive: number | null; // Actual retention duration in milliseconds, null for unlimited
  pollFrequency?: number; // Suggested polling interval in milliseconds
  error?: string; // Error message if status is "failed"
}
```

`TaskStatus` is the type for task states such as `working` and `completed`. The proposal is a historical record of the experimental tasks feature in the `2025-11-25` specification.